**If I move Claude's generated code into my own locked-down container with no outbound network, does anything change for Claude? And how would my API-backed tools still work?**

From Claude's perspective, nothing changes. This setup is self-managed sandboxed execution, a way to implement programmatic tool calling (Claude writing code that invokes your tools) on your own infrastructure. As with client-side direct execution, where your application runs the code locally, Claude gets a code execution tool and a description of the available functions. The difference is that the code runs in a sandboxed container under security restrictions, such as no network egress.

Tools that require external resources need additional work: you have to provide a protocol for running those tool calls outside the sandbox.